`PreToolUse` and `PermissionRequest` hooks each got a new rule in Claude Code 2.1.323 for the case where a tool's permission check fails. If a `PreToolUse` hook returned "allow" and the check then fails with an error, Claude Code decides the call as if no hook had answered. If the check fails on input that a `PermissionRequest` hook rewrote, Claude Code asks again, or refuses the call where nobody can answer.